**Historical-log surveys and dataset medians as budget inputs**

Historical-log surveys and dataset medians estimate token use from past traffic or from the dataset itself. For budgeting an eval of a Claude-powered app they are unreliable, routinely off by 2-4×. They don't reflect the mode flags, cache state, agentic turn count or retries that the eval actually runs with. The estimate should come only from the `usage` values recorded by the pilot, a trial run of the real eval on some of its inputs.